**Code review: a collector for Compliance API user preferences**

The script under review gathers data from the beta `user_preferences` endpoint of the Compliance API, which serves Claude Enterprise organizations only. Its first request sends `include_unset=true` and `limit=100`. The follow-up request looks like this, and the loop ends as soon as a page holds fewer than 100 results:

```bash
curl --fail-with-body -sS -G \
  "https://api.anthropic.com/v1/compliance/organizations/$ORG_UUID/user_preferences" \
  -H "x-api-key: $ANTHROPIC_COMPLIANCE_ACCESS_KEY" \
  -H "anthropic-version: 2026-10-21" \
  --data-urlencode "limit=100" \
  --data-urlencode "page=$NEXT_PAGE"
```

**Comment 1: the filter disappears after page one.** Each page must carry the same `include_unset` and `user_ids[]` values, and a mismatch produces 400 Bad Request. Add this argument to the follow-up call:

```bash
  --data-urlencode "include_unset=true"
```

**Comment 2: the stopping rule loses data.** A short page, or even an empty one, can be followed by more results on this endpoint. Exit the loop only when `next_page` is `null`, the same moment that `has_more` turns `false`.

**Comment 3: the page size and token handling are fine.** A `limit` of 100 is the maximum, against a default of 20. Returning the `next_page` token untouched as `page` is correct.

**Comment 4: keep `include_unset=true` if a full roster is the goal.** Without it, the list contains only members who set at least one of `conversation_preferences` or `cowork_global_instructions` and whose instructions are not withheld. With it, all current members appear, with `null` standing in for unset or withheld values. For a handful of people, either list can be narrowed with `user_ids[]`, which takes up to 10 IDs.